**Q: I've heard that prefixing a command with `sudo` or `env` no longer gets it past a Bash deny rule in Claude Code. Is that so?**

It is. Claude Code 2.1.113 changed Bash deny rules to match commands wrapped in `env`, `sudo`, `watch`, `ionice`, `setsid` and similar exec wrappers, meaning programs that run another command.

That release made two more security changes to permission rules. A `Bash(find:*)` allow rule no longer auto-approves `find -exec` or `find -delete`. On macOS, paths matching `/private/{etc,var,tmp,home}` are treated as dangerous removal targets under `Bash(rm:*)` allow rules. The macOS condition applies only to that last item, the one about `/private` paths.